Someone who wants to study AI and Claude through structured courses and tutorials, without paying, can do so on Anthropic's learning site, Claude Academy. No account is required just to look around, since the whole course catalog can be browsed while signed out. Saved progress and completion badges do require signing in, but a free Claude account is enough for that.